A prompt length of 100K tokens is the dividing line for what Claude Haiku 5.5 costs on the Claude Platform. Once a prompt goes over that length, input rises from $0.10 to $0.50 per million tokens and output rises from $0.50 to $2.50 per million tokens. Prompt caching follows the same split: reads go from $0.01 to $0.05 per million tokens, and writes go from $0.125 to $0.625, at a 5-minute time to live. A prompt of exactly 100K tokens is billed at the lower Haiku 5.5 rates.